A tabletop wargame companion app writes battle reports, and its developer logs only the final text of each reply. A tester asks how many models touched one odd report, and the log can't say.

The app calls the Claude API with server-side fallback, the beta feature (header `server-side-fallback-2026-07-01`) that has the API retry a request on another model after a safety classifier refuses it. The answer to the tester's question is already in the response, split across two places. `usage.iterations` records every model that ran, in the order of the attempts. The `fallback` content blocks carry the category of each refusal. Logging both lets the developer reconstruct the sequence of models and the refusal categories along the way.

One case has no `fallback` block: sticky routing sent the turn straight to the fallback model, so nothing declined. A `fallback_message` entry identifies such a turn.